**Briefing: reading an issue and joining its discussion through the Linear GraphQL API**

*Scope.* This briefing covers issue content, comments and reactions as described in the API reference of the linear-api skill, which belongs to the Linear plugin in anthropics/claude-tag-plugins.

*Finding the issue.* A single issue is fetched with `issue(id:)`, given either a UUID or a human identifier like "ENG-123". When the identifier is unknown, `issues(filter, orderBy, first, after)` lists issues across the workspace, `viewer { assignedIssues(...) createdIssues(...) }` returns the caller's own, and `team(id)`, `project(id)` and `cycle(id)` each offer an `issues` list.

*What the fields hold.* The issue's `description` is Markdown, and `descriptionState` is ProseMirror. `branchName` gives the suggested git branch, `priority` is a value from 0 to 4, and `relations` covers blocks / blockedBy / related / duplicate.

```graphql
issue(id: "ENG-123") {
  title description branchName priority
  comments(first: 50) { nodes { id body createdAt } }
}
```

*Commenting.* `commentCreate(input: {issueId, body, parentId})` posts a comment. Like an issue description, the `body` is written in Markdown. Supplying `parentId` makes the comment a threaded reply. An existing comment is edited with `commentUpdate(id, input: {body})` and removed with `commentDelete(id)`.

*Reacting.* `reactionCreate` adds an emoji reaction, and its input identifies a comment (`commentId`), an issue (`issueId`) or a project update (`projectUpdateId`). The `emoji` field takes the shortcode, so a 👍 is requested as `"+1"`. Calling `reactionDelete(id)` takes the reaction away.

```graphql
reactionCreate(input: { commentId: "<comment id>", emoji: "+1" }) { success }
```